**Q: So a DCF workbook built with the dcf-model skill from Anthropic's financial-services repository contains no typed-in numbers whatsoever?**

It does contain some, but only of three kinds. The skill permits hardcoded numbers in a Discounted Cash Flow (DCF) model for raw historical inputs; for assumption drivers, meaning growth rates, WACC (weighted average cost of capital) inputs and the terminal growth rate; and for current market data such as share price and debt balance. Nothing else may be typed in as a number. Projections, margins, discount factors, present values and sensitivity cells must all be live Excel formulas under the skill's rules.